The treasurer of a community theater, Meera, is drafting next season's budget. The board has voted to stop paying for the shared Claude subscription that the production staff use, and she wants to know which payment will disappear so that her forecast is right.

For a Claude Team plan, canceling the subscription means that the organization won't be charged for the next billing cycle. Meera can therefore strike the upcoming cycle's charge from her spreadsheet as soon as the cancellation is done. The current cycle still runs its course, and the staff keep access to Claude until it ends. The cancellation itself has to come from an Owner or Primary Owner of the theater's organization, who does it in Organization settings > Billing.